**Q: I need usage reports and billing account info from Zoom Phone for our sub accounts. Are any of those APIs associated with `phone:master`?**

Several are. Zoom's classic OAuth scope `phone:master`, described as "View and manage all sub accounts' Zoom Phone information", includes reporting and billing APIs in the scope reference of the partner-built Zoom plugin in Anthropic's knowledge-work-plugins repository. The reporting entries include Get operation logs report, Get call charges usage report and List past call metrics. For billing accounts, the scope is associated with List billing accounts, which lists them, and Get billing account details, which retrieves the details of a billing account.